A plain-looking document from Claude can result from a prompt that said nothing about appearance, since default styling is what Claude uses when no cues are given. Someone who wants distinctive typography, color and formatting, for instance in a Word reading guide for a literature review, should describe the desired look. Asking for a "clear visual hierarchy", something "beautifully designed", or the feel of a "premium research tool" is called using design language, and it lets Claude make those styling choices.